**Q: I aimed the standard `Anthropic` client at the Bedrock URL and exported my AWS access keys. Shouldn't it sign requests with them?**

No. When the standard client is pointed at `bedrock-mantle` (the Amazon Bedrock endpoint serving Claude's Messages API), it can authenticate with a bearer token and nothing else. For SigV4, AWS's request-signing scheme, each SDK requires its dedicated Mantle client:

- Python and TypeScript: `AnthropicBedrockMantle`
- C#: `AnthropicBedrockMantleClient`
- Go: `bedrock.NewMantleClient()`
- Java: `BedrockMantleBackend`
- PHP: `MantleClient`
- Ruby: `Anthropic::BedrockMantleClient`
- Rust: `bedrock_mantle::Client`

In Python, the swap looks like this:

```python
from anthropic import AnthropicBedrockMantle

client = AnthropicBedrockMantle(aws_region="us-east-1")
```

Check your environment as well. Unless you pass credentials at construction, `AWS_BEARER_TOKEN_BEDROCK` wins over the AWS credential chain that holds your access keys.